Version 1.14.0 of the `ant` CLI, Anthropic's command-line tool, was released on 2026-06-30 with a group of Managed Agents additions. It added API support for event delta streaming, agent overrides, reverse pagination and vault credential injection scoping. Webhook events for agents and for deployments were added in the same release.